Last spring, an agricultural sensor maker proved to Anthropic that it administers its Google Cloud project, where a crop-alert writer calls Claude Models on Google Cloud (Google managed). This week the team set up Claude Models on Google Cloud (Anthropic managed) in that same project, and a developer wonders whether to start over.

One linked cloud account is enough, because a linked Google Cloud project covers both forms, Anthropic managed and Google managed. The late addition calls for a refresh, which verifies the project again and links its new Claude Platform organization to the company's own.

The developer opens the project on the Verification Portal's **Linked accounts** page and clicks **Refresh**. The button appears only for an AWS account or Google Cloud project linked with the standard "Link a cloud account" steps. The company can't undo the new link itself, so it checks for reasons to wait first.